The `/v1/environments` endpoint shares its data handling status with `/v1/agents` and `/v1/sessions`, because all three fall under Claude Managed Agents, a beta feature of Claude Platform. That status has two entries. For HIPAA it reads "Not eligible". For zero data retention (ZDR) it also reads "Not eligible", and the one exception is self-hosted Managed Agents under Legacy ZDR. The exception concerns ZDR only and leaves the HIPAA entry as it is.